The "Copy" button on a published Claude artifact copies its code so you can build your own version. This is available on Free, Pro, Max, and Ultra plans, for legacy artifacts (those made in a chat before September 16, 2026) published from a chat. After copying, start a new chat, paste the code, and describe the changes you want. Your version is separate, so the original is unaffected. Only do this with artifacts from people you trust, since you are bringing someone else's code and content into your chat. Treat it like a file from an unknown sender.